The monthly export at a used-car marketplace lists exactly 20 message batches, although the team submitted far more to the Claude API. The developer's first idea is to raise the limit until everything fits.

List methods in the Claude API are paginated, meaning that results arrive a page at a time. The export awaited one call and saw only the first page. The Anthropic TypeScript SDK can walk all pages through auto-pagination: loop over the list call with `for await ... of`, without awaiting the call first.

```typescript
const client = new Anthropic();

const all = [];
for await (const messageBatch of client.messages.batches.list({ limit: 20 })) {
  all.push(messageBatch);
}
console.log(all.length);
```

As the loop runs out of items, the SDK fetches more pages on its own. The `limit` can stay at 20, and `all` ends up holding the batches from every page.